# Decision guide: maintaining a published Claude Code plugin

Find the situation that matches yours. "Your own marketplace" means a `.claude-plugin/marketplace.json` file that lists the plugin, as opposed to a listing in Anthropic's directory, the catalog browsed on claude.ai and in Cowork.

| Situation | What to do or expect |
| :- | :- |
| A change is ready, you publish through your own marketplace, and `plugin.json` sets `version` | Raise `version` and push. It reaches people who run `claude plugin update` and people who have auto-update on. |
| Other plugins declare a version range on yours | Put a git tag on the release, since tags are what those ranges resolve against. |
| Your plugin needs another plugin from the same marketplace enabled | Add it to the `dependencies` array in `plugin.json`, as a bare name or as an object with a semver `version` range. |
| The plugin's `name` has to change and no alternative exists | Add the `renames` map to the marketplace file. |
| A user sees the plugin in Claude Code as `<name>@synced` | They installed it from Anthropic's directory on claude.ai, so it sits on their account and Claude Code loads it under that form. |

Two rows deserve more detail. A declared dependency needs no separate step from the user, because Claude Code installs and enables it along with your plugin. The `renames` map is a last resort: it moves existing installs to the new name so that they don't fail with `Plugin "<name>" not found in marketplace`. A new label needs only `displayName`.